An agricultural-supply retailer wants its crop-advice chatbot offered through several clouds. The developer's TypeScript code sends Claude Fable 5.2 (`claude-fable-5-2`) requests with a backup model named in each one, and the plan is to copy those calls unchanged to every deployment and to a nightly bulk job.

That backup setting is the beta `fallbacks` parameter, which makes the Claude API re-run a declined request on another model server-side, and it doesn't travel everywhere:

- Amazon Bedrock, Vertex AI and Microsoft Foundry: unavailable.
- Claude Platform on AWS: not listed in the docs.
- Batches API: rejects the parameter.

On those cloud platforms, the replacement is client-side. Register `betaRefusalFallbackMiddleware` on the TypeScript client and leave the `fallbacks` parameter out. The nightly job must also drop `fallbacks` from its requests if it runs through the Batches API.